**An approval prompt for a dev server, even in Bypass permissions mode**

A developer on a third-party (3P) deployment of Claude Desktop may see a Code session stop and request approval to start a dev server despite running in Bypass permissions or Auto mode. That is expected wherever deny or ask rules in managed settings, or Claude Code's sandbox (on by default for macOS, Linux and WSL), restrict shell commands. Release v4.4212.0 introduced the prompt on 2026-10-29 for servers started from `launch.json`.